Between classes, a history teacher uploads a lesson file whose header carries a TEKS 113 code. He has no time to answer questions that the file already settles.

For uploaded social studies lessons, Anthropic's `k12-lesson-differentiation` skill tells Claude to read the file first. Claude then confirms the grade level, the subject (history, civics, geography or economics), the standard, the learning objective and the lesson structure. The skill also tells Claude to extract the state from the standard code when one is present, store it, and not ask the teacher if the code reveals it. Its example mappings are TEKS 113.xx → Texas, California HSS/CCSS → California, and MA Curriculum Framework → Massachusetts. In this case the code indicates Texas, so the state question is skipped.